The Claude in Chrome allowlist and blocklist, set by Team and Enterprise owners, govern the URLs that Claude can navigate to and act on. They do not stop a page from loading when a user manually types a blocked URL into Claude Cowork's built-in browser in the Claude Desktop app. The page appears with the banner "This site is blocked by your organization's policy", and Claude's tools are disabled on that page.